**Repeating a dependency check without starting it by hand**

Work that comes back every week, such as checking for outdated dependencies, can be put on a cron timer in the Claude Managed Agents beta (`managed-agents-2026-04-01`). The request must name an agent, in any shape CreateSession accepts, and an environment. It also carries the first message and the timing, given as a cron expression plus a time zone. The resource this creates is a deployment, made with CreateDeployment.

```json
{
  "agent": { "type": "agent", "id": "agent_def456", "version": 4 },
  "environment_id": "env_abc123",
  "initial_events": [
    { "type": "user.message", "content": [{ "type": "text", "text": "List outdated dependencies." }] }
  ],
  "schedule": { "type": "cron", "expression": "0 20 * * 5", "timezone": "America/New_York" }
}
```